`prUrlTemplate` is a Claude Code setting added in version 2.1.119 (April 23, 2026). It pointed the PR badge in the footer at a custom code-review URL instead of github.com. That release also introduced `CLAUDE_CODE_HIDE_CWD`, which hid the working directory in the startup logo. The first is configured as a setting, while the second is an environment variable.